**Q: My async tool takes several minutes, and when I finally send its result on a message thread I get a 404. Is my thread ID wrong?**

Probably not. A message thread (a Messages API beta, header `message-threads-2026-08-12`) stores the conversation on the server only briefly so that later requests can send just the new messages. It expires 5 minutes after its last request. An async tool call that runs for minutes can outlast that window, so the request delivering its late result comes back as a 404 error. You then have to replay: send the whole conversation from your own copy in a new request with `"thread": {"type": "create"}`, with the result included. Always keep the full history on your side so that this recovery is possible.